An operations manager at a growing company has a single agent that handles everything poorly: it forgets context, answers in inconsistent formats and acts without any checks. Her developer asks which tutorial covers splitting the work and putting rules around it.

The answer is Notebook 01, Chief of Staff, in the Claude Cookbook's agent SDK tutorial series (as of September 12, 2025), built on the `claude_agent_sdk` Python package. It teaches the advanced features of memory, output styles and planning mode. It shows multi-agent coordination through subagents, and it handles governance through hooks and custom commands. It also covers enterprise-ready agent architectures. The complete code is in `chief_of_staff_agent/`. One limit applies: that agent interacts only with its own filesystem, so reaching outside systems is left to Notebook 02, which adds MCP (Model Context Protocol) servers.